A text editor tool session on the Claude API alternates between the developer's application and a supported model such as claude-opus-5-6, in six steps:

1. The application sends the tool together with a user prompt.
2. Claude issues a `view` command to examine a file or directory.
3. The application runs that command and returns the results.
4. Claude requests a modification, for example with `str_replace` or `insert`.
5. The application makes the edit and returns the results.
6. Claude gives its analysis and explains what it found and changed.